Code that parses scope failures from the Claude Compliance API has to handle two spellings. Delete endpoints report their requirement as `Needed: [...]`, while the other endpoints write `Needed one of: [...]`. In both cases the message opens with `Missing required scopes.` and then names the calling key's own scopes after `Got:`. Comparing the two lists shows which permission is absent. The response that carries this text is an HTTP 403 whose `error.type` is `permission_error`.